**When the Changes card is out of view**

Opening the diff or creating a pull request in a Claude Code cloud session starts from the **Changes** card, and the side panel containing it can be hidden. Check the session's title bar first for a button named **Activity panel** or **Show session rail** and click it. If you find no such button, go through the **⋯** menu in that title bar: choose **View options** (or **More > View options**), followed by **Show session rail**.